**Got a `StructuredMessage<ContactInfo>` from the Claude Java SDK. How do I get the `ContactInfo` out? `text()` sounds like it gives a string.**

On a structured response, the last `text()` call hands back your typed instance. A `StructuredMessage<T>` is what `create()` returns for structured outputs, where Claude's JSON follows a schema derived from your class. Stream the content blocks, flatten them to text blocks, take the first, and call `text()` on it:

```java
static class ContactInfo {
    public String name;
}

void main() throws Exception {
    AnthropicClient client = AnthropicOkHttpClient.fromEnv();
    StructuredMessageCreateParams<ContactInfo> params = MessageCreateParams.builder()
        .model(Model.CLAUDE_OPUS_5_6)
        .maxTokens(1024)
        .addUserMessage("Extract the name: John Smith wants a demo.")
        .outputConfig(ContactInfo.class)
        .build();

    StructuredMessage<ContactInfo> response = client.messages().create(params);
    ContactInfo contact = response.content().stream()
        .flatMap(block -> block.text().stream())
        .findFirst().orElseThrow().text();
}
```

The inner `block.text()` selects text blocks, and the final `.text()` yields the parsed `ContactInfo`.